To post a plain text or markdown message in Zoom Team Chat under an authenticated user's identity, an application works with the scopes `chat_message:write` and `chat_channel:read` and sends this request:

```
POST https://api.zoom.us/v2/chat/users/me/messages
```

According to the API Selection Guide in the Zoom Plugin's team-chat skill, that endpoint, that pair of scopes and those two message formats belong to the Zoom Team Chat API.